Connecting AI agents to Azure services is the stated purpose of a server listed among the Claude marketplace plugins on claude.com. The listing calls the connection seamless and says it is created by implementing the Model Context Protocol (MCP) specification, found at https://modelcontextprotocol.io. The server described this way is the Azure MCP Server.